A car-wash membership chatbot ran a pilot with one franchise group, which used its own bucket and key. The pilot has ended, and a different group is starting. The developer's shortcut is to rename the pilot's Claude workspace and hand it to the newcomer.

That shortcut sends data to the wrong company. Under Enterprise Frontier Safeguards (EFS) on Claude Platform, setting `user_profile_id` to a customer's user profile ID in the Admin API create-workspace request links the workspace to that customer, and the customer can't be changed or removed afterward. If the second group's traffic ran on the pilot's workspace and user profile, its safety data would go to the first group's bucket and key.

A workspace and its user profile are never reused for another customer. The developer onboards the new group, waits for Anthropic to approve its user profile, and creates a new workspace with that profile's ID in `user_profile_id`.